**Are my hearts and profile stuff in the Claude export?**

Yes. A Claude data export includes your Claude profile and your hearts. It also lists the artifacts you added to your profile or to Explore, as well as the ones you asked to add.

Each heart is recorded with when you gave it. The artifact's link appears alongside if that artifact is still public, so a heart on something that's no longer public will show the time you gave it without a link. You can request the export from Settings > Privacy on the Claude web app or Claude Desktop.